**New to this. How do I actually word the framing for a Seedance segment? Examples would help.**

Write it as though you were describing a still composition. The QuickDesign skill in anthropics/claude-plugins-community recommends this for Seedance R2V (reference-to-video) segments in its first-frame reference, and its sample phrasings include these:

- "Medium shot framing chest-up"
- "Over-the-shoulder, with the laptop screen visible in foreground"
- "Wide shot, full body in frame, environment dominant"
- "Vertical 9:16 selfie POV — face fills the upper two-thirds of the frame"

Each line states what is in view when the segment begins, and none of them says how the camera moves afterward.